**Q: We're going multi-cloud with Claude. Should I keep a separate table of minimum cacheable prompt sizes for each platform?**

One table keyed by model is the starting point. The minimum cacheable prefix, the shortest prompt prefix that prompt caching will store, is model-dependent, and each model's figure applies on every platform where that model is available. Claude Opus 4.8's 1024-token minimum, for instance, goes with the model.

Amazon Bedrock deserves an extra check. Anthropic's docs also direct Bedrock users to AWS's prompt caching documentation for three things: per-model minimums, failure behavior and usage-field names. For the Bedrock part of your deployment, read the AWS material before you hard-code thresholds or write monitoring that parses usage fields.